**An unattended code migration that never waits**

A developer's agent converts a repository file by file, firing each request seconds after the last. A colleague suggests storing the repeated context for longer "just in case."

That precaution costs money here. Claude's prompt cache holds the repeated prefix of a request for 5 minutes by default, written at 1.25x the input price; the 1-hour duration is written at 2x. With turns only seconds apart, the shorter lifetime does not lapse between them, so the 5-minute default is the right setting on any Claude model.

In Anthropic's tests with no pauses, the default came out about 19% cheaper than the 1-hour setting on Claude Sonnet 5.5 and about 15% to 18% cheaper on Claude Opus 5.5. The migration agent should use caching and leave the duration at its default.